An empty `messages` array has a specific use on Claude message threads (beta, header `message-threads-2026-08-12`), where the Messages API stores the conversation and continue requests send only what is new. Sending `"messages": []` in a continue request, with `previous_message_id` set to a paused response's `id`, resumes that turn. A new `user` message should wait until the pause is over. Should the API answer with a 404, send your own copy of the conversation, paused response included, as a new create request. These steps apply to a `pause_turn` response.